# Glossary: tools, output and compaction in the Claude API

Each parameter defined here can appear in a body sent to the beta `POST /v1/messages/count_tokens` endpoint.

**`tools`.** Definitions of the tools that the model may use. They fall into two types, client tools and server tools.

**Client tool.** A tool that the developer's own code runs. The model may request it through a `tool_use` content block carrying the generated input. Returning the result is optional and is done with a `tool_result` content block.

**Server tool.** A tool with behavior of its own, which the client tool cycle does not describe. The web search tool is one example.

**`tool_choice`.** The setting for how the model treats the provided tools. It covers four cases: no tool use at all, the model's own decision, any available tool, or one specific tool.

**`output_config.format`.** The structured outputs setting. It pairs `type: "json_schema"` with a `schema` field holding the JSON schema that specifies Claude's output format.

**`output_config.task_budget`.** The configuration for tracking a token budget across contexts.

**Compaction request.** A call to `POST /v1/messages` with `compaction` set, which summarizes the conversation in `messages`. The parameter cannot share a request with `context_management`.

**`compaction` block.** The only content in the response to a compaction request, which arrives with `stop_reason` `"compaction"`. Subsequent requests send this block at the start of `messages` and drop the messages that it summarizes.